**Never written cron before. In `"0 20 * * 5"`, which number is which?**

Scheduled deployments in Claude Managed Agents (beta) use standard POSIX cron for the schedule's `expression`. There are five fields, in this order: `minute hour day-of-month month day-of-week`.

Reading `"0 20 * * 5"` from left to right, the minute is 0, the hour is 20, day-of-month and month are both `*`, and day-of-week is 5. Paired with a `timezone`, that gives a weekly run at 8:00 PM local time. The finest granularity available is one minute.

You don't have to compose these by hand. The Claude Console can generate cron expressions and validate the ones you write.